Listing sessions, fetching a single local session, and reading transcripts are all done with GET requests in the Claude Compliance API. These operations are split by session kind: paths containing `/local` handle local sessions, and paths containing `/remote` handle remote sessions. Together the five operations form the Sessions group, whose shared path prefix is shown below.

```
/v1/compliance/apps/sessions
```

No method other than GET appears among the five Sessions endpoints.